The metrics-review skill, which belongs to Anthropic's product-management plugin, gives guidance on how hard OKRs (Objectives and Key Results) should be. It asks for OKRs that are ambitious but achievable, and for stretch OKRs it names 70% completion as the target. The skill adds that OKRs should be uncomfortable. Its test is confidence: a team that is confident it will hit every one of its OKRs has not made them ambitious enough.